Path names and orchestration patterns come from different places in the `rest-api` skill of the Zoom plugin, which lives in Anthropic's knowledge-work-plugins repository. For orchestration patterns, the place to look is the skill's `examples/` folder, though the examples are not authoritative for path names. To discover which Zoom Marketplace API endpoints exist and how their paths are spelled, the file to use is the inventory `marketplace-apps.md`, which sets out this division in its notes.